A warehouse software developer asks his new Claude agent to fix an inventory script, and it suggests changes to functions that don't exist in his project. He gave it a tool for writing files but nothing for looking around.

The cause is missing context. Claude has no inherent knowledge of anyone's specific environment. An agent needs tools to read from and understand the current state of whatever system it is working with, and the quality of that context gathering directly affects how well the agent performs.

Claude Code and Computer Use illustrate the remedy. Claude Code reads existing files before it makes changes, and Computer Use receives a screenshot of the interface with each tool call. The developer should add tools that let his agent read the project's files, so that its edits are based on the script as it actually stands.